**With one reference file per domain in an Agent Skill, how does Claude know which file to open?**

`SKILL.md`, the main instructions file, tells it by acting as overview and navigation. Anthropic's BigQuery example uses two parts. An "Available datasets" list names each domain, summarizes its topics and links its file. A "Quick search" part supplies grep commands for locating specific metrics. An excerpt:

````markdown
## Available datasets

**Finance**: Revenue, ARR, billing → See [reference/finance.md](reference/finance.md)
**Product**: API usage, features, adoption → See [reference/product.md](reference/product.md)

## Quick search

Find specific metrics using grep:

```bash
grep -i "revenue" reference/finance.md
grep -i "api usage" reference/product.md
```
````

The full example also lists Sales and Marketing with links to `reference/sales.md` and `reference/marketing.md`, and includes `grep -i "pipeline" reference/sales.md`.